Code with Claude London: Extended (20 May 2026) opened its sessions with a community general session on the Founder stage, given by Boris Cherny, Head of Claude Code at Anthropic. The schedule ended with a closing reception. Demos and office hours ran all day: attendees could drop by for a demo between sessions, but office hours required signing up in advance.